A job-interview practice app lets the user switch from a friendly interviewer to a tough one while keeping the dialogue so far. Rebuilding every request setting by hand is error-prone. The SDK helper for message threads (Claude API beta, header `message-threads-2026-08-12`, which keeps a conversation on the server) offers the params for this: `thread.params`, written `thread.Params` in C# and Go, `thread.params()` in Java and `$thread->params()` in PHP.

The params hold the helper's fields and the full conversation. Passing them to the method that creates a helper starts a new thread, and the app can give that thread a different `system` prompt for the tough interviewer. One thing doesn't carry over in most SDKs: except in Ruby, the params leave out the request options, so the app passes those again when it creates the new helper.